**Working with memories inside a memory store on Amazon Bedrock**

Creating, listing, retrieving, updating and deleting are the five things that can be done to memories in a memory store through the Amazon Bedrock beta API. Each request goes to a path starting with `/anthropic/v1/memory_stores/{memory_store_id}/memories`, where the placeholder identifies the store. The Claude platform docs group these operations in the beta API reference titled Memories (Amazon Bedrock), under the names Create a Memory, List Memories, Retrieve a Memory, Update a Memory and Delete a Memory.